**Anthropic's directory (claude.ai/directory)**

The directory at claude.ai/directory is Anthropic's catalog of plugins and connectors, and people browse it inside Claude. Developers who have built a plugin, or the MCP server behind one, can submit it for a listing. Submission is open to anyone on a paid Claude plan, and there is no partner program to apply to beforehand. A submission does not appear right away, because Anthropic checks each one before it is listed.